Date, merchant, and category are the three ways a user can drill into transactions to understand their spending when Claude is connected to their OnePay accounts. The same connection allows an investment portfolio and crypto holdings to be monitored next to cash. Both capabilities are described in the Claude marketplace listing for the integration called OnePay.